A data analyst at a logistics firm is comfortable with Python scripts and wants to build her own MCP server so that Claude can call her team's internal API. She wonders whether she has to write the protocol handling by hand or pick among third-party packages.

The MCP Python SDK is the official Python library for MCP, and it is the starting point in Claude Academy's course on building an MCP server. The course installs it in a new virtual environment with Python 3.11 or later, so she checks her Python version first, creates a fresh environment and then runs:

```bash
pip install "mcp[cli]"
```

With the SDK installed, her next step is to create a file named `server.py`, where she creates the server and writes each tool as a Python function.